RFC 8252 describes the role that your own login page must play when an app opens it for Sign in with Claude (beta): the page acts as the app's OAuth server. The app sends its own `state` and code challenge. Your page hands back only a single-use code, solely by redirecting to a registered URI that the app receives on the device. Match that URI exactly, apart from a local URI's port. If an HTTPS URI opens in a browser, its server discards the code and redirects to an error page. The app checks `state` and redeems the code with its verifier.